**Q: What should I have ready about skills and agents before the design phase of create-cowork-plugin?**

Phase 3 of Anthropic's create-cowork-plugin skill gives Claude a list of questions for each. For a skill, expect to say which user queries should trigger it, which knowledge domains it covers, and whether it should include reference files for detailed content. If the skill represents a user-initiated action, Claude also asks which arguments it accepts and which tools it needs, such as Read, Write, Bash or Grep. For an agent (a subagent definition), the questions are whether it should trigger proactively or only when requested, which tools it needs, and what its output format should be.